A homeowners' association archive saves whatever Claude reads from board members' links. Webpages are stored legibly, but the meeting minutes turn up as a string beginning `JVBERi0x`. Nothing is corrupted: the Claude API's web fetch tool returns PDFs as base64-encoded data.

```json
{
  "type": "web_fetch_result",
  "url": "https://example.com/minutes.pdf",
  "content": {
    "type": "document",
    "source": {
      "type": "base64",
      "media_type": "application/pdf",
      "data": "JVBERi0xLjQKJcOkw7zDtsOfCjIgMCBvYmo..."
    }
  },
  "retrieved_at": "2025-08-25T10:30:02Z"
}
```

A successful result, found inside a `web_fetch_tool_result` block, holds `url` (the address fetched), `content` (a document block with the fetched content), and `retrieved_at` (the time of retrieval). The archive should check the `type` within the document's `source` and decode `data` when it is `base64`. The `url` and `retrieved_at` values can label each saved file.